Getting a generated CSV or image out of Claude Platform and into an application is a Files API download. When the code execution tool (Claude's sandbox for Bash commands and file operations) creates a file in the Files API, that file stays available until you delete it. From a terminal, the CLI fetches it with `ant files download`. In application code written with the Python SDK, the TypeScript SDK or the Ruby SDK, the method to call is `client.files.download()`.